A developer building a building-inspection app has been chopping each case into small pieces: site photos go to one service for captions, and long code books are trimmed to a few pages before Claude sees them. She wonders whether Claude Fable 5.1 could take a whole case at once.

Claude Fable 5.1 (`claude-fable-5-1`) accepts both text and images as input, so photos and written notes can go to the model together without a separate captioning step. Its context window, the amount of material it can work with in one request, is 1M tokens. What comes back is text, so the model can write the inspection report but does not return annotated pictures. On the synchronous Messages API, a Claude Fable 5.1 response can be at most 128K tokens long, which sets the ceiling for a single report.